**When is a fixed thinking budget still the correct choice on the Claude API?**

It belongs on older Claude models. There you enable extended thinking with `thinking: {type: "enabled", budget_tokens: N}`, where N is at least 1024 and smaller than `max_tokens`. These Python arguments to `client.messages.create(...)` satisfy both limits:

```python
max_tokens=16000,
thinking={"type": "enabled", "budget_tokens": 4096},
```

Newer families work differently. Fable / Mythos 5/5.1/5.2, Opus 4.6+ and Sonnet 4.6+ should use adaptive thinking, `thinking={"type": "adaptive"}`. The budget is deprecated on Opus 4.6 and Sonnet 4.6, and Fable / Mythos 5/5.1/5.2, Opus 4.7+ and Sonnet 5+ reject it with a 400.